Marcus has inherited a very large dataset of Google search data at a news publisher. Access was approved before he arrived. He doesn't know whether any days are absent, what a single row represents, or how to query the tables without running up costs.

His questions line up with gsc-api-bulk-export-contract, a skill in the GSC (Search Console) Optimizer - Automations.app plugin listed in the Claude marketplace. As the listing describes it, the skill audits an already authorized Search Console bulk-export dataset. The audit covers daily partitions, table grain (what each row stands for), missing exports and cost-safe query planning. Large exports are one of its stated uses. The condition matters: the skill is described for a dataset that is already authorized, which Marcus's is. He adds the plugin to Claude from its marketplace page and uses this skill for the audit.